# How to read a Claude Tag channel and trace its reply mode in Terraform

This procedure uses the `anthropic_beta_claude_tag_slack_channel` data source from the Anthropic Terraform provider (`anthropics/anthropic`, in public beta) to read a Slack channel set up for Claude Tag.

**1. Look the channel up.** The `find_one_by` argument takes Slack's own identifiers. Setting `include_inherited` to `true` returns the settings that apply in the channel rather than only those it stores.

```hcl
data "anthropic_beta_claude_tag_slack_channel" "example" {
  include_inherited = true

  find_one_by = {
    slack_workspace_id = "T0123ABCD"
    slack_channel_id   = "C0456EFGH"
  }
}

output "slack_ids" {
  value = data.anthropic_beta_claude_tag_slack_channel.example.slack
}

output "reply_mode_source" {
  value = data.anthropic_beta_claude_tag_slack_channel.example.sources.reply_mode
}
```

**2. Confirm the channel.** The first output prints the read-only `slack` block, which holds the identifiers that Slack uses for the channel. Its `channel_id` begins with `C` or `G`, as in `C0456EFGH`. Its `workspace_id` identifies the workspace the channel is in and begins with `T`, as in `T0123ABCD`.

**3. Pick the setting to trace.** The read-only `sources` block names the settings level, or levels, that each setting's value comes from. It offers a member for each of `enabled`, `environment_id`, `guest_policy`, `instructions`, `model` and `reply_mode`. The second output selects `reply_mode`, which describes how Claude takes part in the channel.

**4. Interpret the result.** If the channel stores a reply mode, `sources.reply_mode` names the channel. If the channel stores none and the read uses `include_inherited=true`, as this configuration does, the level is `default`. Only a channel stores a reply mode, and no settings level passes one on. A channel with none stored follows the reply mode chosen in Slack, if one was chosen, and otherwise `automatic`.